**Q: My user needs a fresh consent link for an MCP tool in Claude Managed Agents on Bedrock. How do I request one?**

Answer the pending `agent.mcp_elicitation` event with `accept`, using a `user.mcp_elicitation_response` event. The elicitation is the MCP server's request that a person act, for example by signing in or giving consent at a link, and `accept` is what you send when the person needs a new link.

Sending it does not guarantee a replacement. A new link comes only if the MCP server asks again, so the outcome depends on that server. Keep watching the session's event stream after you respond, and build your interface to cope with no new link arriving. This applies to the Managed Agents beta on Amazon Bedrock, and only while the session still accepts events.